Which internal MCP server should receive a given request? In MCP tunnels on Claude Platform, now in research preview, the request's hostname decides, and a component inside your network makes the choice. That same component ends inner TLS, the second TLS session opened from Anthropic's back end, and checks that the IP addresses of upstream servers lie within an allowed range. It is Anthropic's routing component, and its canonical name is the proxy.